"Enterprise AI only works when it can verify who it is acting on," said a company that is bringing its business identity and relationship data into environments like Anthropic's Claude. Its stated goal is AI systems and agents that work from verifiable data, grasp real-world connections and produce the deterministic, auditable outcomes that financial workflows require. The data assets are the Commercial Graph and D-U-N-S Number of Dun & Bradstreet, which calls them the global standard and says its team members also use Claude.